**Design note: an internal dashboard over marketplace validation**

This note describes how a tool built on `POST /v1/organizations/plugin_marketplaces/validate_repository` should present results. The endpoint belongs to the Plugins API, which only Claude Enterprise organizations without HIPAA readiness enabled can use, and it checks whether a public GitHub plugin marketplace would synchronize into claude.ai.

**Separate reports from errors.** A successful HTTP call does not mean a usable marketplace. When the repository is private or missing, or lacks the requested branch or commit, the endpoint still returns a report, with `valid: false`. Refusals follow a different path: the general HTTP errors, plus a 403 whose `error.details.error_code` is `sandbox_egress_restricted`. The tool should branch on HTTP status first and on `valid` second.

**Render errors and warnings differently.** A `plugin_errors` entry is flat, with `name`, `error` and `error_code`, for example `marketplace_sync_plugin_missing_manifest`. A `plugin_warnings` entry pairs a `name` with a `warnings` list of `error_code` and `message`, for example `marketplace_sync_zipball_symlink_dangling`. Manifest problems appear at the top level, with a code such as `marketplace_sync_manifest_not_found`.

**Label what was not verified.** Plugin sources outside the marketplace are fetched from GitHub without signing in. A private source is therefore reported as not found or as needing a GitHub sign-in, and the dashboard should mention that "not found" can mean private. A source hosted somewhere other than GitHub is never fetched during validation; the report says it will be checked at actual synchronization, so show it as unchecked.

**Do not build history from the activity feed.** Validation calls leave no entry on the Compliance API activity feed, so any list of past runs must come from the tool's own records.